A web developer has two prompts for one TypeScript agent session and needs the second to wait until he has changed the model and the approval rules.

The TypeScript Claude Agent SDK supports this with streaming input. He passes `query()` an async generator of `SDKUserMessage` objects that holds the second message behind a promise. After the first `result` message, he calls the setters and then releases it. On assistant messages, `message.message.model` shows which model answered.

```typescript
import { query, type SDKUserMessage } from "@anthropic-ai/claude-agent-sdk";

function userMessage(text: string): SDKUserMessage {
  return { type: "user", message: { role: "user", content: text }, parent_tool_use_id: null };
}

let startSecondTurn!: () => void;
const secondTurnReady = new Promise<void>((resolve) => {
  startSecondTurn = resolve;
});

async function* turnPrompts(): AsyncGenerator<SDKUserMessage, void> {
  yield userMessage("Reply with exactly: ready");
  await secondTurnReady;
  yield userMessage("Reply with exactly: done");
}

const session = query({
  prompt: turnPrompts(),
  options: { model: "claude-sonnet-5" },
});

let completedTurns = 0;
for await (const message of session) {
  if (message.type === "assistant") {
    console.log(message.message.model);
  } else if (message.type === "result") {
    completedTurns += 1;
    if (completedTurns === 1) {
      await session.setModel("claude-opus-5");
      await session.setPermissionMode("acceptEdits");
      startSecondTurn();
    } else {
      break;
    }
  }
}
```